**Q: I want to write my own MCP client from scratch, mostly to learn. Is the Claude "MCP connector" the thing that teaches that?**

No, the two serve different goals. The MCP connector is what Claude Platform offers for connecting to Model Context Protocol (MCP) servers, so look there when your aim is simply to connect to a server.

Building your own MCP client is covered by the Model Context Protocol's own guide, published at modelcontextprotocol.io: https://modelcontextprotocol.io/docs/develop/build-client. Since you want to construct the client yourself, that guide is your starting point. If you later only need a connection to an MCP server from Claude Platform, the MCP connector is the feature to read about.